A Claude API request can match an entry that was cached with a 5-minute lifetime and then miss at a 1-hour `cache_control` block further along in the prompt. When that happens, the earlier hit is disregarded in working out where cache reads end for billing. In prompt caching with mixed TTLs, that boundary is named position `A`, the token count at the last hit that counts.